**What no browser can do in an embedded Zoom meeting**

Switching browsers will not make end-to-end encryption (E2EE) available, and it will not let a web participant be remote controlled. Both rows are marked unsupported for Chrome, Firefox, Safari, Edge, iOS/iPadOS and Android alike. The encryption that those six platforms do support is TLS 1.2 + AES-GCM. These are limits of the Zoom Meeting SDK for Web, as documented in the browser support reference of the partner-built Zoom plugin for Claude.